**Pre-launch checklist: scheduled delivery of Security posture events to a SIEM**

Use this list before relying on a job that copies Security posture activities (type `org_security_control_attestation_updated`) from the Compliance API Activity Feed into a security information and event management (SIEM) system. The job needs a Compliance Access Key that covers the organization, with the `read:compliance_activities` or `read:org_audit` scope, and the organization must be one that has these activities.

**Inspect the handler.** If the job ingests the full feed, trace what happens when an activity arrives with a `type` or a field value missing from your mappings. The correct outcome is that the activity passes through.

**Inspect the query.** Look for a `created_at.gte` or cursor that only advances between runs. A job that asks solely for newer activities misses any Security posture activity that becomes queryable late, since its `created_at` is already in the past, and an unfiltered request is just as exposed. Each run should re-read the last 4 hours, with a 15-day re-read once a day.

**Inspect the store step.** Overlapping windows return the same activity repeatedly, so the loop must check the `id`:

```text
for activity in page.data:
  if activity.id is not in stored_ids:
    store(activity)
    add activity.id to stored_ids
```

**Run the live test.**

1. Ask someone to attest to a security control, meaning they record a statement about one recommended setting or practice.
2. Run the read loop against `GET /v1/compliance/activities`, repeating until it stores the activity for that attestation.
3. Run the loop once more.

The test passes when the run in step 3 does not store the same activity again.